When a guest finishes booking, a hotel concierge chat slips in a new behind-the-scenes instruction: switch from selling rooms to recommending restaurants. Running this on Claude from OpenAI client code, the developer inspects how that late instruction is delivered.

The Claude API's OpenAI SDK compatibility layer hoists system and developer messages. Wherever they sit in the conversation, it pulls them out, concatenates them with a single newline (`\n`) between them, and supplies the result as the top-level `system` field, ahead of every message. The restaurant instruction thus ends up beside the room-selling one, with its position lost.

To add system instructions partway through a conversation, the concierge needs mid-conversation system messages in the native Claude API. Prompt caching also requires the native Claude API, because the compatibility layer does not support it.